**The answer was already in the conversation**

Claude Opus 5.6 has a `get_weather` tool and fetched the San Francisco weather a moment ago. The user asks it to repeat the temperature, and Claude can reply without another call because the context holds the answer. It likewise responds directly to conversational turns, creative tasks, and questions of stable knowledge, saving calls for requests that match a tool's described capability and lack an answer in context. This turn-by-turn judgment comes from `{"type": "auto"}`, the value that the Claude API's `tool_choice` parameter takes when a request doesn't set it.